`'off'` is the log level at which the Anthropic TypeScript SDK shows no log messages, but deprecation warnings are an exception to it. They can appear at every level. For warnings about a deprecated model or a deprecated `thinking` setting, the SDK calls `console.warn`, and it does so even when a custom logger has been set on the client.

```typescript
const client = new Anthropic({
  logLevel: "off" // deprecation warnings can still appear
});
```